**The Claude Cookbook's SQL recipes**

"How to make SQL queries with Claude" and "Text to SQL with Claude" are two Claude Cookbook recipes that convert natural language into SQL. The first, by Alex Albert and dated March 2024, supplies Claude with the database schema as context. The second, by Mahesh Murag and dated September 2024, applies retrieval-augmented generation (RAG), chain-of-thought and self-improvement techniques. Both sit in the RAG & Retrieval category.